`~/.claude/cache/gateway-models.json` stores the results of Claude Code's gateway model discovery and is refreshed on each startup. On Windows the path is `%USERPROFILE%\.claude\cache\gateway-models.json`, and if `CLAUDE_CONFIG_DIR` is set, the cache lives under that directory instead. When the discovery request fails or the gateway doesn't implement `/v1/models`, the `/model` picker falls back to the cached list from the previous startup or to the built-in model list.